Hardware choice is still open for a vending-machine telemetry company that needs a server for its Claude connection. One spare Linux box has an Arm processor and the other has an x86-64 processor, and the developer has assumed that only the second would work. With MCP tunnels in Claude Enterprise, both architectures had images. Release 3.0.0 of the tunnel stack, from December 15, 2026, published its two container images for `linux/amd64` and `linux/arm64`. Those images were the proxy image `tunnel-gateway` at `v1.0.0`, which also ran the setup component, and the tunnel client image `tunnel-client` at `v0.4.9`. The x86-64 box corresponds to `linux/amd64` and the Arm box to `linux/arm64`, provided it is 64-bit. On a Linux host, the stack is deployed with Docker Compose, after verifying the release.